A developer working on a code-review agent wants it to be able to consult a second Claude model. She wonders where to name that model in Terraform and whether any model will do.

The `anthropic_beta_agent` resource in the Anthropic Terraform provider calls the consulted model an advisor, and it can be named in two places. One is `multiagent.coordinator.agents.advisor`, a block on an entry in the coordinator's agent list. The other is `multiagent.multiagent_20261001.advisor.enabled`, part of the setting that controls whether the session's primary thread can consult an advisor model. Both blocks take an optional `model` string that holds a Claude model id.

Not every model qualifies. In both places, the model must be permitted as an advisor for the agent's own model, which is the one set in the resource's required `model` attribute. Her choice of advisor therefore depends on the model that powers the review agent.